The sample Condition in the `fhir-developer` skill of Anthropic's Claude for Healthcare plugin is a FHIR R4 resource that draws on three code systems. Its `clinicalStatus` is `active` from the `condition-clinical` system, its `verificationStatus` is `confirmed` from the `condition-ver-status` system, and its diagnosis is SNOMED CT `73211009`, displayed as Diabetes mellitus:

```json
"clinicalStatus": {"coding": [{"system": "http://terminology.hl7.org/CodeSystem/condition-clinical", "code": "active"}]},
"verificationStatus": {"coding": [{"system": "http://terminology.hl7.org/CodeSystem/condition-ver-status", "code": "confirmed"}]},
"code": {"coding": [{"system": "http://snomed.info/sct", "code": "73211009", "display": "Diabetes mellitus"}]}
```